A strategist covering both stocks and bonds is drafting a quarterly outlook. He would like prices, company financials, consensus forecasts and economy-wide figures available in Claude, and he wants to check the exact tool names before adding anything.

FactSet AI-Ready Data, a Claude marketplace listing that connects FactSet's financial data and analytics to Claude, includes six tools whose names match his list:

- FactSet_GlobalPrices
- FactSet_BondPrices
- FactSet_Fundamentals
- FactSet_EstimatesConsensus
- FactSet_Metrics
- FactSet_Macroeconomics

These six are part of the 24 tools that the listing names. The listing also says it brings FactSet global prices, fundamental analysis and earnings estimates into Claude. The strategist connects it through the "Add to Claude" button.